**Q: We plan to reach `claude-opus-5-5` through both Microsoft Foundry and Google Cloud (Google managed). How much of the JSON payload can one builder function produce for both?**

Most of it. Anthropic's Claude Messages API examples for those two platforms share six body fields: `max_tokens`, `messages`, `stream`, `system`, `thinking` and `tools`. The `system` field is an array of text blocks. The shared part, with the tool schema shortened, is:

```json
{
  "max_tokens": 1024,
  "messages": [{"content": "Hello, world", "role": "user"}],
  "stream": false,
  "system": [{"text": "Today's date is 2024-06-01.", "type": "text"}],
  "thinking": {"type": "adaptive"},
  "tools": [
    {
      "input_schema": {
        "type": "object",
        "properties": {
          "location": {"description": "The city and state, e.g. San Francisco, CA", "type": "string"}
        },
        "required": ["location"]
      },
      "name": "name"
    }
  ]
}
```

Each platform then adds one field. The Foundry body adds `"model": "claude-opus-5-5"`, and the Google managed body adds `"anthropic_version": "2026-10-21"`.